**I'd love to log what each Claude Code subagent concluded. Is there a hook for when one finishes, and what does it get?**

Use `SubagentStop`, which runs when a subagent has finished responding. Beyond the common input fields it receives `stop_hook_active`, `agent_id`, `agent_type`, `agent_transcript_path` and `last_assistant_message`. The last one holds the text of the subagent's final response:

```json
{
  "hook_event_name": "SubagentStop",
  "stop_hook_active": false,
  "agent_id": "def456",
  "agent_type": "Explore",
  "last_assistant_message": "Analysis complete. Found 3 potential issues..."
}
```

One exception applies on Claude Code v2.1.271 or later: a subagent running with the `SubagentHandback` tool delivers its report through that tool, and `last_assistant_message` then carries only its closing text, if any.